**Decision Guide: Does Java LSP (Eclipse JDT.LS) Fit a Given Java Project?**

Java LSP (Eclipse JDT.LS) is a plugin that brings a Java language server, a code-analysis program, to Claude Code. The questions below match common project traits against what its Claude marketplace listing states.

**Which Java version does the project use?** Any version from 1.8 through 24 falls inside the supported range. The listing does not claim support for versions outside that range.

**How is the project configured?** Three configurations are supported. Two involve build tools, Maven and Gradle, and the third is the standalone Java project.

**Does the project rely on annotation processing?** Annotation processing is the handling of Java annotations during compilation. The plugin includes support for it.

**Does the code depend on external libraries?** For those, the plugin includes automatic source resolution, meaning that it resolves library source code automatically.

**Is moving around the codebase a main need?** The plugin's navigation features include type search for finding types, call hierarchy for tracing calls between methods, and code outline for viewing how code is structured.

As an illustration, a Gradle project on a Java version between 1.8 and 24 that uses annotation processing and several external libraries matches the listing on version, configuration, annotation processing, and library sources alike.